`account:write:admin` is the Zoom classic OAuth scope labeled "View and manage account info". The classic scopes reference in the Zoom plugin, part of Anthropic's knowledge-work-plugins repository, ties it to both get and update APIs for three kinds of settings: account settings, locked settings and an account's webinar registration settings. It also lists "Get indicators settings" along with its deprecated version, "Update the account owner", "Upload virtual background files" and "Delete virtual background files".